An architecture practice with offices in three cities runs a Claude Enterprise organization on claude.ai. Its systems developer wrote a self-service portal in which office managers click a button to take a leaver off the account. One leaver is an organization admin, and the developer is deciding how the button should treat her.

The portal uses the Admin API with an Enterprise Admin API key created in claude.ai, and the members endpoints do apply to Claude Enterprise. Admins are outside what it can remove: in a Claude Enterprise organization, organization admins cannot be removed through the Admin API. They have to be removed in claude.ai organization settings at https://claude.ai/admin-settings.

For admins, the portal should show that link and open a manual task. Claude Console organizations follow another rule, where admins can be removed through the API with the right credential, although a few organizations get a 400 error with any credential.